# A note to the new owner of our plugin releases

You now control which plugin version our members are served, using the Claude Enterprise Plugins API. With a key that has the `write:plugins` scope, the Python SDK call looks like this:

```python
client = anthropic.Anthropic()

plugin = client.organization.plugins.update(
    "plugin_01Hq3vX8kZcN2mB7pR4tY9wL",
    served_version_id="pluginver_01Jd5sK2nQ8wE4rT6yU1iO3p",
)
print(f"served_version_id: {plugin.served_version_id}")
```

It sends `POST /v1/organizations/plugins/{plugin_id}` and works on organization-owned plugins; a member's plugin returns `403`. An older version ID rolls back, and a newer ID promotes a build that was stored but not served. Members have the change before the call returns, and no new version is created.

`served_version_id` is required and is the only field you can update. Extra fields, `null`, `latest` or a value without the `pluginver_` prefix all return `400`. An ID that is not a version of this plugin returns `404`, so copy IDs from the plugin's versions list.

Know the side effects before your first call:

- **The plugin becomes pinned**, meaning later uploads are stored without being served automatically. You cannot unpin it through the API or in claude.ai. Passing the currently served version is enough to pin an unpinned plugin.
- **Saves in claude.ai stop moving the served version.** That lasts until someone chooses a version in claude.ai or a publish into the plugin goes through, and the plugin stays pinned in both cases.
- **Any wait is canceled.** A version that was waiting for its content scan stays stored, and someone must choose it before it is served.

One case leaves no trace. If the plugin is pinned and nothing is waiting, resending the served version changes no field, records no event and skips the scan check, yet the pin is now set through the API.